A monitoring service at a software consultancy counts its Claude Compliance API calls and stays far below 600 per minute, yet it still gets throttled now and then. The developer suspects a bug in the counter.

The counter may be fine. The 600-per-minute limit is shared by all keys under the parent organization, so other keys use it too, and it is only one source of a 429 `rate_limit_error`. Four other limits can be exhausted:

- The second request budget of the remote session endpoints, which cover sessions that run in the cloud.
- The remote session list's lower limit for requests with `order_by=updated_at`.
- The Security posture endpoint's own lower limit.
- A separate delete budget for the parent organization, which a project or file delete in the new projects experience can exhaust.

Logging the endpoint and query behind each 429 shows which of these could apply.